While tidying a shared `.claude/settings.json`, a team lead finds an old line meant to control how word-deleting shortcuts behave in the Claude Code prompt. Switching its value changes nothing on her up-to-date install, and she worries that it could invalidate the file.

```json
{
  "keybindingFlavor": "classic"
}
```

The `keybindingFlavor` setting has been deprecated since Claude Code v2.1.261 and has no effect. The prompt's word-editing keys now always follow readline conventions, as in Bash, whichever value is present. The key is a string, `"classic"` or `"readline"`, can sit in any settings file, and is unset by default.

Claude Code still accepts `keybindingFlavor`, so a settings file that sets it stays valid. She can leave the line in place, or delete it as dead configuration once everyone is on v2.1.261 or later.